**When I return a result for a tool call that came from a workflow thread, do I have to route it back with the thread ID?**

No routing is needed. In Claude Managed Agents (beta), you answer a tool call from one of a dynamic workflow run's threads with the `tool_use_id` or `custom_tool_use_id` alone. The call reaches you on the primary thread's stream (the session-level event stream), and the tool-use event includes a `session_thread_id` naming which of the run's threads made it. That field is useful when you want to log the caller or show a reviewer which thread is asking. Reply promptly, because the call becomes void once the run finishes with that thread or ends, and a later tool result can be refused with a 400.